Austin Ray, a Senior Software Engineer, is quoted in the account of Ramp in Anthropic's article "Fix software bugs faster with Claude" (October 28, 2025). Speaking about Anthropic's command line tool for agentic coding, Ray said: "When we discovered Claude Code, our teams immediately recognized its potential and integrated it into our workflows." The quotation follows the article's list of Ramp's results with the tool.